**Couldn't a `check_status` tool replace the wait tool?** I've built job-polling agents for years. With async tools on the Messages API, why not let Claude poll until the job is done?

Repeated checking is what the wait tool (`wait_20261101`) is there to prevent. When Claude has nothing to do or say until a result arrives, its alternatives without that tool would be checking the work again and again or ending its turn with nothing to say. With it, Claude calls `wait`, and your application answers that call when it's ready.

Waiting isn't forced. On the supporting models, Claude Opus 4.8 and newer, Claude can deliver a report or answer the user and end its turn, and you send the result later. The wait tool entry is also required once `messages` holds a running or late result.